In-cluster MCP servers can be refused by a tunnel proxy because of how a managed Kubernetes distribution assigns Service addresses. Some place them outside `10.0.0.0/8`, `172.16.0.0/12`, and `192.168.0.0/16`, the only ranges that the proxy of an MCP tunnel on Claude Platform (research preview) dials by default. Test for this by running `kubectl get svc kubernetes -n default -o jsonpath='{.spec.clusterIP}'`. A non-private result means you should find the Service CIDR and enter it in `upstream.allowed_ips`, together with any private ranges still in use, since setting it replaces the default.